`status`, `period`, `resolution`, `created_at` and `resolved_at` are top-level fields in the example response of the Claude API's beta Get Spend Limit Increase Request endpoint. Their example values are shown in this excerpt:

```json
{
  "created_at": "2019-12-27T18:11:19.117Z",
  "period": "daily",
  "resolution": {
    "type": "decision"
  },
  "resolved_at": "2019-12-27T18:11:19.117Z",
  "status": "approved"
}
```

Both `created_at` and `resolved_at` are timestamps, while `resolution` is an object with a `type` of `"decision"`.